**Design note: applying the four MCP App principles to a meeting confirmation card**

Our MCP App, an interactive interface that Claude displays within a conversation, confirms a scheduled meeting in an inline card, the compact component embedded directly in the dialogue. This note records how Anthropic's four design principles for MCP Apps and the card's constraints shaped it.

*Conversational* means fitting naturally into dialogue without making users learn new interaction patterns. The card has two ordinary buttons, "Confirm" and "Cancel". That matches the limit of 2 actions, and both sit at the bottom as required.

*Contextual* means using the arguments Claude passes to our tool to inform what we display and when. We use them to choose the meeting shown. The card lists title, date, time and room, which stays within the ceiling of 4-5 data points.

*Integrated* means inheriting styling and conventions from the containing environment, so we take the look of the card from the host.

*Adaptive* means coping gracefully with variable sizing, mobile viewports and diverse accessibility needs. The card's height auto-fits its content, and nothing scrolls inside it. On mobile, where inline cards render full-width within the conversation, the fields reflow for the narrower viewport so that no horizontal scrolling appears, and every tap target measures at least 44pt.

We rejected two proposals. An attendee detail view was cut because inline cards allow no drill-ins, breadcrumbs or multiple views. A popover for changing rooms was cut because cards allow visible controls only, with no menus or popovers.